# Architecture decision record: Claude tracing for a Go service and a C# service

**Context.** Two services call the Claude Messages API through the Anthropic SDK, one in Go and one in C#. The Go service sends prompts that can fill a 1M-token context window. The C# service stays under 200k tokens of English text. Our observability platform accepts payloads larger than 4 MB, and we want conversations readable in OpenTelemetry traces.

**Decision 1: Full content in three places.** The content mode determines whether spans hold prompts and responses, and every SDK client and every Console destination has its own. We set `content` on both SDK clients and choose Full content when adding the destination.

**Decision 2: limits by workload.** The default of 0.75 MB per span is enough for a 200k-token window of English text, so the C# client leaves `Traces.MaxContentBytes` alone. A full 1M-token window takes about 4 MB, so the Go client raises its limit through `option.WithOpenTelemetryTracesMaxContentBytes()`. For API spans we set **Span content** to **Full content** and raise **Maximum content size in MB**, found under **Advanced** in the **Traces** section.

**Decision 3: attributes to read.** Our viewer reads the `anthropic.messages.create` server span: `gen_ai.system_instructions` for the system prompt, `gen_ai.input.messages` for the messages sent, and `gen_ai.output.messages` for the response.

**Consequences.**
- Images and documents show up only as their type, at any limit.
- The default stays under the 1 MB request limit common among platforms and proxies, and our raised limits exceed it. If a proxy in front of the platform rejects large requests, we lower them.
- The platform stores the content under its own access and retention settings, which we check against our organization's requirements before rollout.